**The handoff summary in Claude Tag**

A handoff summary is a message you ask Claude Tag (Claude in Slack) to write when you pass a thread to a teammate. Request it inside the thread being handed over:

```text
@Claude summarize this thread for Marta: what's been tried, what's decided, and what's still open.
```

The result gives the teammate, Marta in this example, the state of the work in one message. The thread's full history remains above it.